The owner of a growing marketing agency has no device management, and many staff work on their own laptops. She'd like them to stop flipping Claude Desktop over to personal accounts once they've started using the agency's.

If her Enterprise Admin Console shows it (only organizations that have ever turned it on or have a saved list see it), the **Block other accounts after a member signs in** switch fits. It sits under **Desktop sign-in** in **Organization settings > Desktop 3P > Connection**. After someone uses Claude Desktop signed in to the agency's organization, the app blocks personal accounts and other organizations' accounts for that computer login from its next start, on personal devices too. The person at the device can remove the block, so the switch doesn't enforce sign-in. Enforcement requires deploying `forceLoginOrgUUID` through device management.